# Decision guide: which products can receive a Claude for Government connector

A Claude for Government connector delivers an MCP (Model Context Protocol) server only to the products that the administrator ticks under **Apply to** in the connector wizard. Two products set conditions of their own, so work through these questions before saving.

**Should the Claude for Microsoft 365 add-in get it?** The **Microsoft 365** option under **Apply to** stands for that add-in. It cannot receive a connector that uses OAuth, and it cannot receive one with any tool switched off.

**Does a tool have to be blocked?** Under **Tool policy**, each of the server's tools is on, off, or unlisted. To stop Claude from using a tool on Claude Desktop, list the tool and switch it off. Doing so for even one tool makes the connector ineligible for the Microsoft 365 add-in.

**Should the Claude Code command-line tool get it?** With **OAuth (pre-registered app)** authentication, two settings are needed: **Callback port** set to the port registered for Claude Desktop, and `http://localhost:PORT/callback`, using that same port, added to the app registration. If the connector has a tenant ID, it isn't delivered to the command-line tool.

**Should no product have it any longer?** Click the remove button beside the connector on the **Connectors** card. The connector is deleted and, when the change takes effect, withdrawn from every product. Check for a same-named connector at a level above before you do: if yours was taking priority over an inherited one, deleting yours brings the inherited one back into force. To keep an inherited connector from the members at your level, add one with the same name and select no products under **Apply to**, which works unless a level above has locked the **Connectors** card.